**Message threads: "Not eligible" twice**

Message threads on Claude Platform have the same status under two data-handling programs. For HIPAA they are not eligible, and for zero data retention (ZDR) they are not eligible either. This covers `/v1/messages` requests with `thread`, the beta parameter that has the API store a conversation briefly so that later turns send only new messages. Threads do not support organizations that have HIPAA readiness enabled. Such an organization sends the full conversation without `thread` instead.